Running several searches over two kinds of material, the internal data that a user has connected and the web, is a job that Claude handles through one named capability. Anthropic calls it Research. The company covers it in an on-demand Claude for Work webinar alongside the Google Workspace integration, and the webinar page tells attendees that they will learn how Claude puts Research to use for this kind of searching.